Take a Claude Managed Agents session in which a user asks for one task, reads the result and then asks for another. Each request arrives as an event and sets the agent working, and each finished task leaves the agent waiting for further input. The working phase carries the status `running` and the waiting phase carries `idle`. In the full lifecycle, written `rescheduling -> running <-> idle -> terminated`, these two are the statuses that the session moves back and forth between.